**Q: I remember Anthropic's hooks article listing eight events for Claude Code. Is that right, and what are they?**

That's right. Anthropic's article "Claude Code power user customization: How to configure hooks", dated December 11, 2025, lists eight hook events, meaning moments at which Claude Code can automatically run a command you have configured. They are PreToolUse, PermissionRequest, PostToolUse, PreCompact, SessionStart, Stop, SubagentStop and UserPromptSubmit. The article says these events cover the full lifecycle of a session, from startup through tool execution to completion. Each fires at a specific moment, so the right one to choose depends on what you want your automation to accomplish.